When a user stops sharing in a Zoom Video SDK session on Windows, the viewing app has three jobs: unsubscribe from the share canvas, clear the window that displayed the share, and drop that share from its tracking. Earlier in the share's life, it subscribes to the canvas at Start, may display a "paused" UI at Pause, and subscribes again at Resume only if needed. Each step responds to a status delivered by `onUserShareStatusChanged`, and together they form the share status flow in the Zoom plugin's screen share guide.